**I've set up chatbots before and always had to write the FAQ myself and type in products one at a time. Same deal with MyChatBot through Claude?**

No, both jobs work differently with the MyChatBot connector. For policies, you tell Claude your shipping rules and returns policy, and Claude writes the FAQ that your MyChatBot sales agent quotes from. For products, you point it at a product feed and it imports the whole catalog. MyChatBot's listing describes the imported catalog as indexed, searchable, and filterable by the attributes your customers actually ask about. The connector's tools include `create_faq_knowledge_base` and `create_product_feed_integration`.